**Contents of `spend_summary`**

The `spend_summary` object in the example response of the Claude API's `GET /v1/organizations/spend_limit_increase_requests` contains nine fields: `actor`, `amount`, `auto_raise`, `currency`, `period`, `period_to_date_spend`, `scope`, `source` and `spend_limit_id`. The example shows `amount` and `period_to_date_spend` as strings, not JSON numbers. The excerpt below keeps only the fields that are not nested objects.

```json
{
  "amount": "50000",
  "currency": "USD",
  "period": "daily",
  "period_to_date_spend": "12050.5",
  "spend_limit_id": "spend_limit_id"
}
```